**Why a Managed Agents session pauses at its spending cap**

If a Claude Managed Agents session has paused because its spend hit the cap set for it, the stop reason that explains the pause is:

```
budget_reached
```

Pausing takes the place of starting new model requests. Spend is measured at list rates, and the limit is a hard one. This cap, part of Anthropic's announcement of August 7, 2026, is called the session's budget. Its amount is given in cents: a $5 cap is written as "500".